**Q: We haven't connected any tools yet. I think the Operations plugin still works without them, and connectors are just an extra. Have I got that right?**

Yes. Every command and skill in the Operations plugin from anthropics/knowledge-work-plugins works standalone, without integrations, using details you provide. MCP (Model Context Protocol) connectors link your tools, and the plugin's README calls the result "supercharged". The pairings are:

| Task | Supercharged with |
|---|---|
| Vendor reviews | Procurement, knowledge base |
| Process documentation | Knowledge base (existing docs) |
| Change requests | ITSM (IT service management), project tracker |
| Capacity planning | Project tracker (workload data) |
| Status reports | Project tracker, chat, calendar |
| Runbooks | Knowledge base, ITSM |